**`client.messages.stream` on the synchronous `AnthropicFoundry` client**

`client.messages.stream` streams a response from Foundry, delivering it in pieces. On `AnthropicFoundry`, the synchronous Foundry client of the Anthropic Python SDK, it is opened in a `with` statement and given `model`, `max_tokens` and `messages`. The resulting `stream` object exposes `text_stream`, which an ordinary `for` loop reads one piece of text at a time.

```python
from anthropic import AnthropicFoundry

client = AnthropicFoundry(api_key="...", resource="my-resource")

with client.messages.stream(
    model="claude-sonnet-5-6",
    max_tokens=1024,
    messages=[{"role": "user", "content": "Write a haiku about programming"}],
) as stream:
    for text in stream.text_stream:
        print(text, end="", flush=True)
```